Before wiring Claude token counts into a PHP booking site for yoga studios, a developer tests the query in a terminal. curl trips over the square brackets in `group_by[]`, and she isn't sure which beta header belongs on the call.

The Usage and Cost Analytics API on Claude Platform is in beta. A curl call needs two things beyond the credential: the beta header on every request, later pages included, and `--globoff` so that curl accepts the `[]` in parameter names.

```bash
curl --globoff \
  -H "x-api-key: $ANTHROPIC_API_KEY" \
  -H "anthropic-beta: analytics-usage-cost-2026-08-24" \
  "https://api.anthropic.com/v1/organizations/analytics/usage?starting_at=$START&group_by[]=model"
```

Her production code can skip this work. The Anthropic SDKs and the `ant` CLI send the header themselves and fetch further pages. In the PHP SDK, the automatic paging goes through `pagingEachItem()`. A Ruby project would use `auto_paging_each` for the same purpose.